In the Messages API, classifier refusals are always on. Their status is Available on Amazon Bedrock, Amazon Bedrock (bedrock-runtime), Claude Platform on AWS, Claude Models on Google Cloud and Microsoft Foundry, each for its own list of models. A refusal means that a safety classifier declined the request, and the response holds no answer or only part of one. An app calling a listed model therefore tests `stop_reason` first and reads `content` afterward. This excerpt shows a refused response from Claude Opus 5.5, which all of these platforms list:

```json
{
  "model": "claude-opus-5-5",
  "content": [],
  "stop_reason": "refusal"
}
```